`toolPolicy` in `managedMcpServers` changed for third-party (3P) deployments in Claude Desktop v18.57950.1 (2026-12-08). In Chat and Cowork, a tool set to `allow` by its exact name no longer asked at every call when a wildcard, such as `"*"`, was set to `ask`. Code was the exception: there, Claude Code's usual approval still applied.